A project manager is waiting on a statement of work before her team can begin. Legal forwards her a report, and she needs to tell from it whether the document has gone out and what follows.

The report comes from the /signature-request skill in Anthropic's Legal Productivity Plugin, and its last two parts answer her:

```markdown
### Status
[Sent for signature / Ready to send / Issues to resolve first]

### Next Steps
- [What to expect after sending]
- [Expected turnaround time]
- [Follow-up if not signed within X days]
```

The status takes one of three values: "Sent for signature", "Ready to send" or "Issues to resolve first". The next steps cover what to expect after sending, the expected turnaround time and the follow-up if the document is not signed within a set number of days. The template leaves that number open as X.